**Adding up everything a request sent in**

Arjun's legal research tool sends the same long reference text with each question. After prompt caching came into play, his logged input figure looked far too small for the amount of text he was sending.

He was reading only one of three fields. In the Claude Messages API (POST `/v1/messages`), the response's `usage` object splits input across `input_tokens`, `cache_creation_input_tokens` (input tokens used to create the cache entry) and `cache_read_input_tokens` (input tokens read from the cache). Total input tokens for a request is their sum. The two cache fields can be null, which this Python snippet over the parsed JSON handles:

```python
total = (usage["input_tokens"]
         + (usage["cache_creation_input_tokens"] or 0)
         + (usage["cache_read_input_tokens"] or 0))
```

For more detail, `usage.cache_creation` breaks cached tokens down by TTL (time to live).